While writing a nightly job that copies Claude course records into a retailer's data warehouse, a developer pastes the admin key into the script so that teammates can run it from the shared repository.

That key deserves more care. An Enterprise Admin API key with the `read:academy` scope lets whoever holds it read members' email addresses and their course records from Claude Academy, Anthropic's course site. It belongs in a secrets manager. The job can receive it through the `ANTHROPIC_API_KEY` environment variable, and the Python SDK client is then created with no key in the code:

```python
client = anthropic.Anthropic()
```

The developer should also update the tooling. Calling the Admin API's enrollments endpoint through an SDK or the `ant` CLI requires the latest version. The endpoint serves Claude Enterprise organizations that don't have HIPAA readiness enabled.